HIPAA status for Claude's web fetch tool is Not eligible. The tool, which retrieves full content from specified webpages and PDF documents, carries a different status for zero data retention (ZDR), where it is Eligible. That ZDR eligibility has limits of its own: restrictions apply to Covered Models, and `web_fetch_20260209` and later versions are not eligible for Legacy ZDR or EFS ZDR by default because they use dynamic filtering, Claude's code-based trimming of fetched content.